**Q: I'm new to plugins and use Claude Code inside VS Code. Where do I enter a plugin's options, and could I accidentally switch off something my team uses?**

Go to the Manage plugins dialog. Claude Code 2.1.285 (September 29, 2026) added a plugin options form to it in the VS Code extension. When you install a plugin that has options, the form asks for the ones that are unset. To change them later, use the gear on the plugin's row.

The same release added a safeguard against the accident you describe. The Manage plugins dialog was changed to ask before removing a marketplace, or before turning off a plugin that your project's shared `.claude/settings.json` turns on.